Grant writers at a small theater want an agent that checks deadlines on two foundation websites and ignores the rest of the web. In Claude Managed Agents this takes settings in two places. The environment, the reusable container template, lists the sites in `allowed_hosts` under `limited` networking, which applies to `web_search` and `web_fetch` and also opens those hosts to the sandbox:

```json
{
  "networking": {
    "type": "limited",
    "allowed_hosts": ["arts.example.com", "grants.example.com"]
  }
}
```

The same sites also go in the tool's `allowed_domains`; alternatively, `blocked_domains` shuts particular sites out. Neither domain list belongs in the `networking` block. `allowed_domains`, `blocked_domains` and `enabled` all go on the tool's `configs` entry in the agent toolset. For the theater's other agents, whose jobs need no web access, `enabled: false` on that entry turns each tool off.